**Local streams versus other users' streams (Zoom Video SDK for Linux)**

Starting the local camera or muting the local microphone is an action on the app's own streams, and that is the kind of action the Zoom Video SDK for Linux exposes through objects fetched from its singleton with the `get*Helper()` methods. The same objects have no control over streams that belong to other users in the session. This limit, stated in the Zoom plugin's video-sdk skill, applies to the group known as the feature helpers.